**Whole blocks, uncounted tokens: quoting in block-level citations**

When a Claude Messages API citation refers to a range of content blocks, it quotes entire blocks and never a fragment of one, since nothing smaller than a text block can be cited. The quote is what you get by joining `content[start_block_index:end_block_index]`. It adds nothing to output token counts, and returning it to the API in later turns adds nothing to input token counts. The quote is stored in the `cited_text` field of the `content_block_location` citation type.